`origin`, a `tool_info` field on some third-party tools in Inference hooks tool call frames (Claude Enterprise only), gives the scheme, host, and non-default port of the tool server's URL. The address can be private or local, including `localhost`. A missing `origin` means unknown, which is different from safe. Every tool with `origin` also has `verified_origin`. It is `true` only when Anthropic connects to the server itself, and `false` means only that Anthropic hasn't confirmed the origin.